**Is there a separate batch client class for .NET?**

*Do I need to instantiate some special batch client to use Claude's Message Batches API from C#, or does the normal one cover it?*

The normal one covers it. In the Anthropic C# SDK, the Message Batches API hangs off the regular `AnthropicClient`, under `client.Messages.Batches`. A message batch is a group of message requests that you submit together and collect results for later. Construct the client with a target-typed `new()` and go through that property path:

```csharp
using Anthropic;

AnthropicClient client = new();
var batches = client.Messages.Batches;
```

The batch operations are methods on `client.Messages.Batches`: `Create` submits a batch, `Retrieve` fetches its current state, and `ResultsStreaming` reads its results.